Sign-in succeeds, the personal account opens, another organization works, yet the company's Claude Enterprise organization is unavailable. This pattern can appear on a phone using mobile data, on home Wi-Fi, or on a laptop with the VPN disconnected. The fix is to connect through one of the networks the company has listed. The cause is the Claude Enterprise IP allowlist, a beta feature whose block extends to that one organization only.